# Intake questions for teams that want their MCP server on the tunnel

Our platform group runs a Claude Enterprise MCP tunnel on Docker Compose. Each server behind it is reached by a route, which is a name plus an internal URL. Please answer these before we write your route.

**1. Does your server require OAuth?** We route only to MCP servers that do. A "no" ends the request.

**2. Where does sign-in happen?** The one other thing that may have a route is your authorization server, if sign-in needs it. It needs a route when it sits inside our network, or when its source-IP allowlist blocks Anthropic.

**3. What name do you want?** Use lowercase letters, digits, and hyphens. `hr-search` works, while `HR_Search` doesn't.

**4. What are the scheme, host, and port?** The URL has the shape `scheme://host:port` and carries no path, so send `http://docs-mcp.example.corp:8080` and nothing after the port. Tell us if it is `https://`, because the proxy then needs `include_system_cas` or a mounted `ca_file` in its settings.

**5. Which IP addresses does the server use?** The proxy's `upstream.allowed_ips` list guards against server-side request forgery. The reference config shows `10.0.0.0/8`, and we set the narrowest ranges that cover the routed servers.

**What we do with the answers.** We list your route twice: with its URL under `routes` in `config/mcp-proxy.yaml`, and by name under `servers` in `config/tunnel-client.yaml`. The `docs` and `search` entries in the reference files are placeholders for real routes like yours, and the stack needs at least one. Any other install of our tunnel uses the same routes.